Two questions come up in design review for a marina's berth-booking agent. What stops a stranger from reaching the connection into the private network? And what stops traffic that is already admitted from running any tool it likes?

The agent uses MCP tunnels on Claude Platform, a research preview on the Claude API, to call private Model Context Protocol (MCP) servers. Each question has its own independent layer. Outer mutual TLS (mTLS) between Anthropic and the transport provider, combined with IP validation, blocks unauthorized clients from the tunnel. OAuth on each MCP server blocks unauthorized use of the tools by authenticated tunnel traffic.

A third layer, inner TLS from Anthropic's back end to the marina's proxy, guards payloads against inspection. Configuring OAuth falls to the marina's team, and it applies to every MCP server that they expose.